Prefill, the technique of writing the start of the assistant's turn as the last message in a request, is rejected by Claude Opus 5.6. A Messages API request that ends this way returns a 400 error. The change affects code migrating from Claude Opus 4.5 or Claude Opus 4.1. Two replacements exist: structured outputs, which tie the response to a schema, and instructions in the system prompt.